Convinced that he sent something malformed, the developer of a garden-planning app starts rewriting his request after one planting calendar comes back unusable. The app uses structured outputs on the Claude API to get JSON that follows a schema, and the response shows `stop_reason: "schema_enforcement_failed"`.

No rewrite is needed yet. This stop reason, which models later than Claude 5.5 can return when output doesn't match the schema, doesn't mean that the request was invalid. The same request can succeed on a second attempt. The SDK doesn't retry at this stop reason, so his own code has to discard the response and send the request again.

If the request includes server tools, they might have run during the first attempt, and they can run again on the resend. Should the second attempt fail too, he then compares the keys and values in the prompt and schema.